# Annotated Work Log: Turning On Enterprise Frontier Safeguards

An administrator at a software company kept this log while enabling Enterprise Frontier Safeguards (EFS, in beta) on Claude Platform. Comments follow each entry.

**Entry 1. "Approval email received. Told the team EFS is still off."**
That is accurate. Approval brings eligibility only. Accepting the terms and setting up a workspace both remain.

**Entry 2. "Signed in at portal.anthropic.com, then Programs, Enterprise Frontier Safeguards, Finish setup."**
This is the Verification Portal, Anthropic's site for applying to programs. **Finish setup** is one of the labels that the setup button can carry. The prompts ask how each organization is used and whether it processes PHI (protected health information), and they lead to the terms, where the company accepts or finishes without them.

**Entry 3. "Our tooling organization isn't offered for linking. No reason shown. Contacted support."**
Contacting Anthropic support is the right response when the prompts omit a needed organization and say nothing about why.

**Entry 4. "Reviewed what getting access changes for our linked organizations. Confirmed the program requirements. Accepted."**
The order matters, because the company can't undo acceptance by itself. There is no second agreement for Enterprise Data Controls: the same terms cover it and EFS.

**Entry 5. "platform.claude.com/settings/programs now shows Configure."**
**Configure** on the Claude Console's **Programs** page is the sign of access.

**Entry 6. "Next up: add cloud resources."**
This company uses EFS, so cloud resources are its next step. Had it wanted only Enterprise Data Controls, it would need no storage bucket of its own.